**Rebuilding the company-briefing agent with breakout configuration**

Someone who has finished the guided demo in Anthropic's agent-sdk-workshop repository may want to see its company-briefing agent built again through the configuration style that the breakouts use. One exercise does exactly that. It reuses the demo's task and its companies, so the way the agent is put together is the new part. That exercise is the `00-warmup` breakout, whose title is "Warmup — The Bridge".